**Q: The compiler is complaining about things like `AudioType` and `YUVRawDataI420` when I include the Zoom Windows Meeting SDK headers. I assume my own code is broken?**

The fault may lie in the headers instead. The zoom-meeting-sdk-windows skill, in the partner-built Zoom plugin of Anthropic's knowledge-work-plugins repository, says the SDK headers have dependency bugs that cause build errors. Its Build Errors Guide, at `troubleshooting/build-errors.md`, provides the required include order and fixes for three missing items: `<cstdint>`, `AudioType` and `YUVRawDataI420`.

For other kinds of build failure, the skill points elsewhere: Interface Methods covers abstract class errors, and Common Issues covers linker errors.